An LLM gateway can refuse a request from Claude for Excel, PowerPoint, Word or Outlook as unauthorized even though the token's declared expiry hasn't arrived. In that case the add-in makes a single call to check for a new token, and it sends the request again if the token that comes back is different. The call goes to the bootstrap endpoint, so this recovery applies when the add-in's gateway configuration comes from such an endpoint.